**I've been treating `content` in the Claude Messages API response as the reply string. Why doesn't printing it give me just the text?**

Because `content` is an array of blocks, each with a `type`. Claude's written reply is inside a text block shaped like `{"type": "text", "text": "..."}`. Loop over the array and read `text` from the blocks whose type is `"text"`. With the Anthropic Python SDK:

```python
import anthropic

client = anthropic.Anthropic()

message = client.messages.create(
    model="claude-opus-5-6",
    max_tokens=1000,
    messages=[{"role": "user", "content": "Name three uses for baking soda."}],
)

for block in message.content:
    if block.type == "text":
        print(block.text)
```

The request above passes `content` as a plain string, which makes the mix-up easy, but the response's `content` comes back as a list.